An Android app that joins or starts Zoom meetings through the Meeting SDK must not have the secret hardcoded in it. Creating the SDK signature or JWT is a backend job in this design. Both points come from the Android Join/Start Pattern, an example in the partner-built Zoom plugin in anthropics/knowledge-work-plugins, where the ban on hardcoding appears among the guardrails.